Tasks became available, without a shell, on third-party (3P) deployments where Claude Desktop had been installed with the older Windows installer (.exe). The change came in v20.10192.0 on 2026-12-29. New conversations on those installs became tasks, which affected retention: `taskSessionRetentionDays` deleted them, and `chatSessionRetentionDays` did not.